**Building just one screen**

Handed a large Figma file, a junior developer at an agency is asked to build only the checkout screen. Aiko does not want to rebuild it by measuring every element, and she needs a way to show an AI agent exactly which part of the file she means.

The Figma MCP server, listed as the Figma connector in the Claude marketplace, generates code from selected frames or nodes. It offers two ways to point at a design. The user can select a frame in Figma, or provide a node URL, meaning a link to a particular part of the file. With either one, an AI agent turns that design into code.

Aiko can select the checkout frame while she has Figma open. If a colleague has instead sent her the node URL for that screen, she can provide the URL.